`install_apps.py`, in the `onboard/scripts/` directory of the `build-with-claude` clone, is the script that the `cardputer-buddy` skill in Anthropic's cwc-makers plugin uses to push a new app to a Cardputer-Adv without re-flashing:

```bash
python3 onboard/scripts/install_apps.py --port <PORT> --src buddy
```

The `<PORT>` placeholder stands for whatever port `detect.py` reported on its last run. Example values are `/dev/cu.usbmodem1101`, `/dev/ttyACM0` and `COM3`.